**Q: Where do I get an org:admin token for reading federation issuers?**

There are two ways to obtain the OAuth access token with the `org:admin` scope that the Claude API's Get Federation Issuer endpoint demands. The first is to log in with the `ant` command and request that scope:

```bash
ant auth login --scope org:admin
```

The second is a workload identity federation rule. A token from either route, provided it has the `org:admin` scope, authorizes `GET /v1/organizations/federation_issuers/{federation_issuer_id}`, the call that retrieves one registered external OIDC identity provider. An Admin API key is not a substitute, since this endpoint rejects those keys.